Seeing what the models can do, and seeing what keeps engineers from moving as fast as they ideally could, were the two benefits that Andy Fang expected from managers shipping code personally. The goal applied to every engineering manager and meant production code taken through all the company's steps to a merge, rather than a local prototype. Fang set it at DoorDash, where he is co-founder and CTO, and explained it to Claude Code creator Boris Cherny in Anthropic's Office Hours series.